Comments that the Code Review service leaves on a GitHub pull request may not match the numbers from an eval run in Claude Code. The mismatch is possible because the service performs a review of its own, separate from the `/code-review` command. Only that command is the subject of the scores produced by `/eval-builder`, the public beta tool that tests reviews on a repository's past bugs.